`cad-adapter.md` describes the adapter surface through which Claude for Manufacturing's prior-model procedure runs. That procedure, defined in `adapt-prior-model.md`, opens an existing CAD model, changes parameters and saves the result as a new document. Every connector behavior listed in the adapter file applies to it: `run(context)`, `print()` as the only output, `readOnly: true` on every inspection call, each call kept under about 25 seconds, and the Design workspace active.